Jonas has drafted seven groupings from interviews with restaurant owners about their ordering tablets. Two of them sound alike, one rests on very little, and none has a settled name. He wants a way to test them before writing the report.

The last three steps of thematic analysis in the synthesize-research skill supply it. The skill is part of the product-management plugin in Anthropic's anthropics/knowledge-work-plugins repository. Theme review checks the themes against the data with three questions: does each theme have sufficient evidence, are the themes distinct from each other, and do they tell a coherent story? His thin grouping meets the first question and his look-alike pair meets the second.

Theme refinement follows, in which each theme is clearly defined and named, with a 1-2 sentence description of what it captures. The report step then writes up the themes as findings with supporting evidence.